A team's own documents teach more about its privacy practice than its spoken answers do. That is the reasoning Claude gives when it announces, at the start of setup, that it will want three documents: the user's privacy policy, the team's standard data processing agreement (DPA), and a single privacy impact assessment (PIA) the user considers good. This request for documents is part of the opening of `cold-start-interview`, the setup skill of the privacy-legal plugin in Anthropic's claude-for-legal repository.